Approval for one live replay against Claude Mythos 5.1 does not cover the next, because every live replay needs the harness owner's involvement or consent. The same need applies to capturing real Claude API request bodies and picking a test slice. A finding such as old tool results being trimmed also raises a question that only the owner can answer: was that edit intended? For these reasons the preserved-thinking migration, which fixes edits that invalidate `thinking` blocks, is an interactive workflow by design.